An agency shares a Slack channel with one of its clients. Tomás, who administers Claude for the agency, has created a tracker account that belongs to that client's project only, and he wants Claude to use it in the shared channel and in no other conversation.

Claude Tag handles this with a bundle, which holds credentials and has its own **Where it applies** list. For a shared or external channel, Tomás puts the narrowed credential in its own bundle and adds only that channel under the bundle's **Where it applies**. The credential is then unavailable elsewhere.

Two layers are at work. The account's project membership in the tracker decides which records Claude can reach, and the bundle decides where in Slack the credential can be used. Adding bundles requires the **Owner** role or the **Claude Tag Admin** permission, under **Organization settings > Claude Tag > Claude's access**.